**Q: Code review question. A teammate flags refused turns in Claude Managed Agents using only `stop_details.type`. Good enough?**

No, that check can miss refusals. In Claude Managed Agents, the `session.status_idle` event reports a refused turn, and the refusal may appear only in `stop_reason.type` or only in `stop_details.type`. Testing either field by itself leaves a gap, so test both and treat a match on either as a refusal.

This Python function does it for an idle event parsed into a dict:

```python
def turn_was_refused(event: dict) -> bool:
    for field in ("stop_reason", "stop_details"):
        value = event.get(field) or {}
        if value.get("type") == "refusal":
            return True
    return False
```

The `or {}` matters because `stop_details` is `null` on every turn that wasn't refused.